**`CLAUDE-SECURITY-RESULTS.sarif`**

`CLAUDE-SECURITY-RESULTS.sarif` is one of the files that a Claude Security plugin scan in Claude Code writes to its `CLAUDE-SECURITY-<timestamp>/` results directory. It contains the same findings as the report, formatted as a SARIF 2.1.0 log. GitHub code scanning can read it, as can any other tool that supports the SARIF standard. The scan files each finding under its CWE weakness category.